**Troubleshooting `GET /v1/skills` (List Skills, Claude API beta)**

**Only 20 skills come back.** Twenty is the default for the optional `limit` query parameter, which controls how many results fit on a page. Raise it as far as `1000`, or fetch the remaining pages. The smallest permitted value is `1`.

**Skills are still missing after raising `limit`.** Look at `next_page` in the response. A string there is a token for more results: send it as the `page` query parameter on the following request. The listing is finished only when `next_page` is `null`.

**The list mixes your own skills with Anthropic's.** Add the optional `source` query parameter, which restricts the results to one origin. `source=custom` keeps only user-created skills, and `source=anthropic` keeps only Anthropic-created skills.

**A skill your team created is absent.** Check whether the request carries `source=anthropic`. That filter excludes user-created skills. Switch the value to `custom` or drop the parameter.

**The call fails with HTTP status 400.** List Skills has two specific error codes that both arrive with status 400, so the status alone cannot tell them apart:

- `claude_code_key_creator_not_member`
- `organization_on_hold`

To see which one occurred, read `error.details.error_code` in the response body. Logging that field next to the status makes the two cases distinguishable later.

**The failure matches neither code.** Those two codes are additions to the general HTTP errors, which any method of the Claude API can return. Error handling for List Skills should cover the general errors as well as the two named codes.